Showing a creator in a given room, holding a product toward the camera and speaking a quoted line, takes one command with three reference photos:

```bash
quickdesign video generate --provider seedance \
  --reference-image product.jpg \
  --reference-image avatar.jpg \
  --reference-image scene.jpg \
  --aspect-ratio 9:16 --duration 12 --resolution 1080p \
  -p '@Image2 in @Image3, holds @Image1 toward camera. She says: "..." No music score. No subtitles or on-screen text.' \
  -o seg1.mp4 --wait
```

In the prompt, `@Image1` is the product, `@Image2` the avatar and `@Image3` the scene, and the `"..."` marks where the speech goes. The command is the sample Seedance 2.0 R2V call that the QuickDesign CLI skill shows Claude for UGC video.